**Is there an open-source server that can both mint and verify the special enterprise tokens MCP uses? I came across Athenz.**

Athenz covers both sides. In the MCP Enterprise-Managed Authorization extension, the enterprise identity provider issues a token called an Identity Assertion JWT Authorization Grant (ID-JAG), and the MCP server's authorization server accepts it and returns an access token. Athenz is open source and is listed as Available, meaning in a production release with no pre-release label, for both issuing and accepting ID-JAGs.

The component that does the work is ZTS. It issues ID-JAGs through token exchange, and it accepts them through the JWT bearer grant. Implementations track different revisions of the IETF ID-JAG draft, so check which one Athenz targets before pairing it with another product.